The `mcp-client-2026-11-21` beta header enables images from MCP tools, which Anthropic launched in beta for the MCP connector on December 18, 2026. MCP stands for Model Context Protocol. With the header on a request, two things happen when an MCP tool returns images: Claude receives them, and the Claude API response includes them in the `mcp_tool_result` block.